**I added a plugin on claude.ai in my browser. Do I have to install it again for my phone and for Cowork?**

No. A Claude plugin, which bundles skills, MCP connectors, commands, and agents into one unit, is recorded on your account for the organization you're in once you install it. You can then use its components wherever you're using that same account.

In chat, whether on the web, desktop, or mobile, the plugin's skills, commands, and connectors are available in your conversations, apart from local connectors, which don't work in chat. In Cowork, its skills, commands, agents, and connectors load the next time you start a task, so begin a new task after adding it.